Helga leads quality assurance at a utility company. In an earlier migration project, she watched a team jump straight into rewriting code without studying it first, then ship without checking the result. Before approving a new tool, she wants to know what order it works in and whether steps can fall away.

The marketplace listing for AWS Transform, a Claude plugin that migrates and modernizes codebases to AWS, addresses this. It says that each transformation follows a strict workflow of four phases, "so nothing is skipped":

assess → plan → transform → validate

By the listing's account, a request such as "modernize my mainframe COBOL" would begin with an assessment, continue with a plan, and only then transform the COBOL to Java. Validation comes last, and it belongs to every transformation the plugin runs.